**I'm sketching the architecture for a Claude agent that uses the browser toolset. Which side does the browsing, and how does that relate to zero data retention?**

Put the browser on your side of the sketch. The browser use tool is client-side: Claude requests actions such as `navigate` or `left_click`, and your application carries them out with its own browser automation. Anthropic does not run the browser actions, and it does not retain page content beyond standard API handling.

The tool's zero data retention (ZDR) status is Eligible, with restrictions that apply to Covered Models. Screenshots, page text, and tab state that you send back are part of your API request content, so they follow the standard retention policy, or your ZDR arrangement if you have one.